**Slug and file location in /demand-intake**

`/demand-intake`, the demand-letter intake skill in Anthropic's claude-for-legal repository, gives each demand a slug, a short identifier built from the demand type, a short counterparty name and the year and month:

```
[type]-[counterparty-short]-[yyyy-mm]
```

The skill confirms that the slug is unique in the plugin's `demand-letters/` folder and then writes the intake file to:

```
~/.claude/plugins/config/claude-for-legal/litigation-legal/demand-letters/[slug]/intake.md
```